Eleven measurements can tell a company whether its Claude support chatbot is working. Four concern the effect on the business: deflection rate, average handle time, customer satisfaction score and sentiment maintenance. The other seven concern Claude's performance on the tasks defined for it: escalation efficiency, content generation effectiveness, topic adherence, citation provision relevance, response accuracy, response relevance and query comprehension accuracy. Developers and the support team agree on measurable benchmarks together, and the result forms the chatbot's success criteria.